# Troubleshooting: URL policy surprises in the TypeScript browser toolset

These entries cover the browser toolset class in the Anthropic TypeScript SDK (beta), driven by a supported model such as `claude-opus-5-6`. The URL policy is the function passed to your driver as `urlPolicy`, which decides whether a `navigate` call may run.

**Every `navigate` to a URL is refused.** Check whether `urlPolicy` is `null`. The SDK treats `null` as an instruction to refuse all such calls, so that a `null` loaded from configuration can't accidentally turn checking off. Passing `url_policy=None` in the Python SDK has the same effect.

**No URL is ever refused.** The option may be `undefined`, which leaves it unset exactly as if you hadn't passed it. With no policy the SDK inspects no URL, and the Claude API applies no URL filter of its own.

**The policy runs, but the page loads anyway.** A refusal has to be a thrown `ToolError`, and an approval is a return with no value:

```typescript
import { type BetaURLContext, ToolError } from "@anthropic-ai/sdk/helpers/beta/toolsets";

function urlPolicy(ctx: BetaURLContext, url: string): void {
  if (!isAllowed(url)) {
    throw new ToolError(`blocked: ${url} is not on an allowed host`);
  }
}
```

Here `isAllowed` is your own boolean test. After the throw, `navigate` is skipped and the message goes to Claude.

**The policy isn't called when the page changes.** This is expected. The SDK consults the policy only for `navigate`, and it skips the values `"back"`, `"forward"`, and `"reload"`. The policy sees the URL in the call and nothing more, so it isn't a network control. Clicked links and redirects need request interception in the driver and egress rules on the container.